The **Your spend** column reports what the app owner pays for a user profile's requests, measured before Anthropic applies any credits. It sits on the User profiles page of the Claude Console, which supports Claude Platform OAuth linked billing (beta). A request billed to the linked customer contributes nothing to this column, though it still counts in **Requests** and **Tokens**. The amount the customer paid and the customer's rates do not appear anywhere on the page.